**Leftover prepaid balance before an upgrade**

A bookkeeper named Luis notices that his company still has unused usage credits purchased for its Claude Team plan. The move to a usage-based Enterprise plan is a week away, and he is thinking of telling staff to use up the balance quickly so the money isn't wasted.

No rush is needed. Any unused balance of usage credits bought for a Team plan rolls over and becomes available on the new usage-based Enterprise plan.

For his forecasts, Luis should also know how the new plan charges: on usage-based Claude Enterprise plans, usage is billed based on actual consumption. The Claude Help Center article "How am I billed for my Enterprise plan?" gives more detail on that billing.